# Code review: a parts-ordering agent that discards its thinking blocks

**Change under review.** A pull request adds an agent on the Claude API that checks stock and places orders through tools, with thinking enabled. Thinking is the reasoning Claude does before it answers, and a response reports it in thinking blocks. The agent saves only text and tool calls to its conversation history.

**Comment 1, blocking: keep the thinking blocks in the tool loop.** During a tool loop, the stretch in which Claude calls tools and the application returns their results, thinking blocks must be stored and sent back. The history builder strips them and has to be fixed before merge.

**Comment 2, recommended: keep them between turns too.** Outside a tool loop, sending the blocks back is advised rather than required. The models that keep earlier blocks use that reasoning, which matters for an agent that should carry its plan into the next user request. Anthropic's example "Build an agent that thinks across tool calls" is the closest match for this design. It builds a small inventory agent that reasons between its tool calls and holds on to that reasoning from one turn to the next.

**Comment 3: remove the filter on the fallback path.** When the agent switches to another model or platform, the code deletes thinking blocks first. Send them unchanged. The API drops any block that the model can't read and doesn't bill for it. Not every switch keeps the reasoning, so check the one we use.

**Comment 4: drop "think step by step" from the prompt.** Thinking already does that work, so start without the line. If the ordering decisions turn out shallow, raise effort first (the setting for how many tokens Claude spends on the whole response), and only then steer thinking from the prompt.